**Managed Agents: which calls happen once, and which on each request?**

The mandatory flow in Claude Managed Agents (beta) is Agent once, Session every run. An agent is the saved configuration, and a session is one run that references it.

| Step | Call | How often |
|---|---|---|
| 1 | `POST /v1/agents` | Once |
| 2 | `POST /v1/sessions` | Every run |

Every session references a `/v1/agents` object that was created beforehand, so the agent has to exist before the first session starts. Create it, store the ID that comes back, and reuse that ID across runs. If your service handles a support ticket per run, for example, each ticket triggers a new `POST /v1/sessions` call, and all of those sessions refer to the same stored agent ID.